**Lex and Claude: A Timeline from Idea to Roadmap**

Lex is an AI-powered writing platform founded by Nathan Baschez. Anthropic's customer case study on the company gives no calendar dates, but it describes these stages.

**1. Spotting the gap.** Baschez believed the market lacked high-quality writing tools. In his words, "The tools that writers and editors use in their workflow aren't nearly as good as those used by programmers and designers." He imagined a writing platform that could rival industry-standard creative software such as Adobe Photoshop.

**2. Working on the interface.** The team's first effort went into the user interface for writers. It addressed pain points such as cumbersome track changes.

**3. Turning to generative AI.** The team soon realized that generative AI could improve the writing process itself, through instant feedback, idea generation and personalized learning.

**4. Selecting a model.** Lex experimented with various large language models and then made Claude its primary AI model. The deciding factors were tone, cost and quality of output.

**5. Launching.** According to the case study, 25,000 new signups arrived within 24 hours of Lex launching its AI-powered features.

**6. Looking ahead.** At the time of the case study, Baschez and his team were refining the user experience, creating an interface where writers could compare versions, collaborate with AI and navigate complex writing projects. Baschez described the division of work this way: "We're focused on improving our application layer, while Anthropic is focused on developing even better models for us to use."